After a Claude model such as Claude Haiku or Claude Sonnet finishes generating text on Amazon Bedrock, that text has to get back to the application's server. The request went out carrying a user message and a model ID, and the answer comes back carrying the generated response. The form in which AWS Bedrock delivers this answer is called an assistant message.